One morning, every laptop at Rahul's agency logs a failed security sensor install in Claude's virtual machine, although nobody touched the package or settings. He is about to reinstall everything when he sees `switched_off` in the records.

In Claude Desktop's EDR (endpoint detection and response) install events, an `edr_outcome_kind` of `switched_off` means Anthropic switched the integration off. A fully third-party deployment has no such switch.

The reason attribute tells Rahul the scope. If `edr_outcome_reason` is absent, Anthropic switched the integration off for every vendor. If it is `vendor_blocked`, then `edr_vendor_id` holds the vendor his organization named in `workspaceVmEdrVendorId` (`coworkEDRIntegrationVendor` before Claude Desktop 19.28495.0), rather than its usual meaning, the vendor the VM says signed the package.